Hana, an IT generalist at an architecture studio, is asked by a colleague how an AI agent can work in his connected email without holding the key to the account.

Claude Duet, Anthropic's agent that uses the apps a person has connected to Claude, handles this by following the design of Claude Managed Agents, the infrastructure Anthropic operates for businesses that run agents in production. Credentials the agent uses on a person's behalf, such as a sign-in token for a connected service, never enter the machine where the agent works.

A placeholder for the credential sits on that machine instead. A proxy outside the machine puts in the real value only as a request is made. The purpose is to keep credentials out of reach of the agent's work.